An MCP client that reacts to new email can use one receive loop whether events reach it by poll, push or webhook. The non-normative appendix of SEP-3415, the MCP Events Extension created 2026-10-05, shows the three steps in Python: open the subscription, read events asynchronously, and end it. The calls are `client.subscribe`, `async for event in sub` and `sub.cancel`.

```python
# Subscribe
sub = await client.subscribe(name="email.received",
                             arguments={"from": "*@anthropic.com", "redact_pii": True})
# Receive events in any delivery mode
async for event in sub:
    details = await client.call_tool("get_email", {"id": event.data["messageId"]})
# Unsubscribe
await sub.cancel()
```